**Q: My server fetched the data Claude asked for during tool use. Now what? Do I just show the raw result to the user?**

The tool use flow has one more step, called the final response. Your application sends the retrieved data back to Claude. Claude then generates a complete response that draws on two inputs, the user's original question and the fresh data your server supplied. If a user asked about the weather and your server got conditions from a weather API, you pass those conditions to Claude, and Claude turns them into an answer to what the user asked.